**I have agent teams enabled in Claude Code. Does that mean Code Mode is off the table?**

Not anymore. Claude Code 2.1.326, released November 16, 2026, added support for turning on Code Mode while agent teams are enabled, so you don't have to disable teams in order to switch it on. The release also had an effect on existing setups: for people who had already turned Code Mode on, sessions with teams on began starting in Code Mode. If your team-enabled sessions started opening in Code Mode after an update, that earlier choice is the likely reason. `claude --version` shows which release you have.